# The agent object returned by Create Agent

Claude Managed Agents, a beta feature of the Claude API, describes each agent as an object. Calling the Create Agent endpoint, `POST /v1/agents`, with `managed-agents-2026-04-01` in the `anthropic-beta` header returns that object, a `BetaManagedAgentsAgent` whose `type` is `"agent"`. Its fields fall into a few groups.

**Identity and description.** The agent has a string `id` and a string `name`. Both `description` and `system` hold a string or null. `metadata` is a map whose values are strings.

**Lifecycle.** `created_at` is a timestamp in RFC 3339 format. `archived_at` gives the date-time at which the agent was archived, and it is null for an agent that is not archived.

**Execution principal.** `execution_identity` names the principal for the agent's runs, and it appears in every response. One form is an AWS IAM role, with `type: "aws_role"` and the role's ARN in `role_arn`. The other is `{"type": "service_account"}`, the Anthropic-managed service account, which is what comes back when runs carry no customer-named principal.

**Capabilities.** `model`, `tools`, `skills`, `mcp_servers` and `multiagent` describe what the agent works with. Every entry in `skills` is a resolved skill with a `skill_id` and a `version` string. An entry of `type: "anthropic"` is a skill managed by Anthropic, while `type: "custom"` identifies one that a user created. Entries in `mcp_servers` are MCP server definitions with three fields: `type: "url"`, a `name` and a `url`.